# What removing a Slack channel from Claude Tag deletes

Claude Tag holds its own data for a Slack channel, separate from what Slack holds. The Claude API has a beta organization endpoint, Remove Slack Channel, that discards this data: `DELETE /v1/organizations/claude_tag/slack_channels/{id}`.

The deletion happens in two stages.

| Stage | What is deleted |
|---|---|
| At once | The channel's stored settings and its Bundle Targets |
| Afterward, in the background | The channel's sessions and their transcripts, its memory, its routines, and the artifacts published from it |

Both stages are permanent. Nothing in either row can be restored, which includes the published artifacts and the session transcripts.

Slack itself is not touched. The channel continues to exist in Slack, and every message in it stays as it was. The request reaches only Claude Tag's data for the channel.

One consequence follows from the first stage. A channel's own `enabled` value is one of its stored settings, so a channel that carried `enabled: false` loses that value in the removal. From then on the channel inherits again, and the next time Claude is used there, the channel can be set up anew under a new identifier. An administrator who removes a channel has therefore wiped Claude Tag's settings, history and memory for it, but has not barred Claude from it.